Four groups showed strong interest in teaching Claude reusable workflows, by Anthropic's account on January 29, 2026: developers who want Claude to follow specific workflows consistently, power users automating repeatable tasks like document creation or research processes, teams standardizing how Claude operates across their organization, and MCP connector builders pairing their integrations with reliable workflows. Anthropic reported seeing this interest since the October launch of the feature in question, Skills, and said so while announcing its guide to building them.